A startup sells a usage-metering proxy that sits between customers and the Claude API. To keep things uniform, it rebuilds each request and substitutes its own standard headers and thinking settings. Customers find that options they set never take effect.

Two items must travel through untouched: the `anthropic-beta` header and the `thinking.block_binding` setting. A library, proxy, or gateway should forward both exactly as the caller sent them.

They matter on Claude models with preserved thinking, where a prefix check can return a 400 error after the system prompt, tools, or an earlier message changes. Callers need `thinking.block_binding`, with the `thinking-binding-controls-2026-08-01` beta in that header, to be able to choose `"drop_block"`, one remedy when thinking fails the check. Forwarding half of the pair is also harmful: a request that keeps the setting after the beta header was removed gets a 400 error.